**How do you want to sign in?** is a question Claude may ask while a user adds a connector, which links Claude to an outside app or service. It comes with two choices. **Continue with Claude** signs the user up, or signs them back in, with their Claude account. **Use a different login** covers any other login. The choice only has to be made if Claude displays the question.